**Holding Claude Code startup for fresh server-managed settings**

In sessions that fetch server-managed settings, Claude Code can be made to wait at startup until a fresh copy has been fetched. An organization turns this behavior on through its managed settings, the only location allowed for it; `~/.claude/settings.json` and the project and local files are not options. The key is `forceRemoteSettingsRefresh`.